**My batch status says "ended", so all my requests worked, right? I was going to grab `result.result.message` from every item.**

Don't treat the batch status as a verdict on each request. With the Message Batches API, every request has its own outcome in `result.result.type`, and the Claude Cookbook's Python example (October 8, 2024) inspects it item by item even once the batch is `"ended"`. It branches on four values, `"succeeded"`, `"errored"`, `"canceled"` and `"expired"`, and touches `result.result.message` only in the succeeded branch:

```python
for result in client.beta.messages.batches.results(batch_id):
    if result.result.type == "succeeded":
        text = next(b.text for b in result.result.message.content if b.type == "text")
        print(f"Content: {text[:200]}...")
    elif result.result.type == "errored":
        print("Request errored")
    elif result.result.type == "canceled":
        print("Request was canceled")
    elif result.result.type == "expired":
        print("Request expired")
```